**How can Claude Security rate severity sensibly when it only sees source code? It has no idea how we deploy.**

You can tell it. A Project in Claude Security (beta, Claude Enterprise) accepts context that code can't reveal: how the code is deployed, who can reach it, and which risks you have accepted. Supply it as notes or as documents such as architecture docs, optionally at creation, and edit it later. Claude stores this in the Project's threat model and draws on it when deciding what to flag and how to rate it. Open the Project's Resources tab to read the threat model or add documents. People with the Full role on the Project can edit them.